**Budget update: automatic resume and `workflow_run.status_running`**

A budget update is a session update in Claude Managed Agents (beta) that either changes the spend cap or removes it. Once the platform accepts it, the work that the budget had paused starts again by itself, and the client has nothing more to send. Every workflow run that the budget paused receives a `workflow_run.status_running` event. Runs that a `user.interrupt` paused are not covered: they stay paused and get no such event from the update.